The 3-statement-model skill belongs to the model-builder plugin in Anthropic's anthropics/financial-services GitHub repository. It guides Claude through completing templates that link an Income Statement, Balance Sheet and Cash Flow Statement. Step 1 tells Claude to analyze the template's structure before entering any data. Step 2 covers filling in data without breaking formulas, Step 3 covers validating formulas, and Step 4 runs quality checks on each sheet after the template is populated.